**Counting a user's web searches and API requests**

How many web searches a user triggered is recorded in `web_search_requests`, a number nested in the `server_tool_use` object of a usage row. How many API requests the row covers is recorded in `requests`, which may be null and which counts execution spans, not HTTP requests, for sandbox or code-execution events (rows that surface with `product: null`). Both sit beside the token counts returned by Get Per-User Token Usage, the legacy Claude API endpoint at `/v1/organizations/analytics/user_usage_report` for Claude Enterprise organizations with a `read:analytics` key.